Kofi, an IT administrator, needs to get rid of a single Claude chat today and has no wish to write an application for a one-off task. He has a terminal, the chat's ID and a compliance API key.

The Claude API's Delete chat compliance endpoint can be called straight from curl. He stores the chat's tagged ID (something like `claude_chat_abc123`) in `CLAUDE_CHAT_ID` and his key in `ANTHROPIC_COMPLIANCE_API_KEY`, then runs:

```bash
curl https://api.anthropic.com/v1/compliance/apps/chats/$CLAUDE_CHAT_ID \
    -X DELETE \
    -H 'anthropic-version: 2026-10-21' \
    -H "Authorization: Bearer $ANTHROPIC_COMPLIANCE_API_KEY"
```

The `-X DELETE` flag sets the HTTP method, the `anthropic-version` header carries `2026-10-21`, and the compliance API key travels as a Bearer token in the `Authorization` header. The command permanently erases the chat and all its associated messages and files, and it cannot be undone, so Kofi should check the variable's value before pressing Enter.